Prioritized optimization candidates, keyword and ad opportunities, search terms and Search visibility are all reviewed, together with mature Google Ads performance, by one skill in HireOtto's plugin for Claude. That plugin is HireOtto Marketing Skills in the Claude marketplace, and the skill for this review is google-ads-weekly-optimization.